**Worked example: denying a tool call and redirecting the agent**

Priya has agent and environment IDs in `$AGENT_ID` and `$ENV_ID`, and she wants to supervise a Claude Managed Agents (beta) run from her terminal with the `ant` CLI. She creates a session, sends the task and attaches:

```sh
SID=$(ant beta:sessions create --agent "$AGENT_ID" --environment-id "$ENV_ID" --title "Task" --transform id -r)
ant beta:sessions:events send --session-id "$SID" \
  --event '{type: user.message, content: [{type: text, text: "Summarize X"}]}'
ant beta:sessions connect "$SID"
```

Partway through, a tool call pauses for approval. This happens under `always_ask`, and under `auto` when no determination was made. Her input line turns into **Allow tool call?** and offers three answers: **Yes**, **No**, and **No, and tell the agent why**.

Priya picks the third and types that the agent should read the file and leave it unchanged. The CLI reports her decision as a `user.tool_confirmation` event and places her explanation in `deny_message`.

Later she decides that the summary is heading the wrong way and presses Esc, which sends `user.interrupt`. She writes a two-line correction, using Ctrl+J for the break (Alt+Enter would also work), and presses Enter to deliver it as a `user.message`.

With the agent working again, she presses Ctrl+C. Her terminal detaches while the session continues. When she runs the same `connect` command after lunch, the complete history loads again.